The IT manager of an architecture practice is asked to approve Claude Cowork for staff. His question is simple: when the agent runs in the cloud, can it send data to any address on the internet?

According to Anthropic Deputy CISO Jason Clinton's guide to agentic AI, it cannot in Claude Cowork's remote sessions, where the agent loop runs in an isolated, temporary sandbox on Anthropic-managed infrastructure. All traffic leaving that sandbox passes through a mandatory proxy, which the sandbox cannot reconfigure or bypass, and only allowlisted destinations are reachable. The control is called egress allowlisting. It matters because an agent compromised by hidden instructions in content it read would have no attacker-controlled destination to send data to. The same feature is also part of Claude Managed Agents.